The general counsel of a private company handles deals, board minutes and subsidiaries, and she needs to tell a new tool which of her duties to cover. Part 0.5 of the cold-start interview, the setup skill of the corporate-legal plugin in Anthropic's anthropics/claude-for-legal repository, is module selection and takes 1–2 minutes. It asks which of four modules, or practice areas, are part of her regular work:

1. **M&A**: buying, selling, investing or divesting business units
2. **Board & Secretary**: board meeting prep, minutes, resolutions, committee management
3. **Public Company**: SEC reporting, disclosure committee, §16 filings, insider trading
4. **Entity Management**: subsidiary management, registered agents, cap table, annual filings

She replies with the numbers that apply, here 1, 2 and 4. The selection determines which sections get built in her practice profile.